# The plugin marketplace validation report

Claude Enterprise organizations can use Anthropic's Plugins API to test a zipped plugin marketplace before synchronizing it into claude.ai. The API is not offered to Claude Platform (Claude Console) organizations or to those with HIPAA readiness enabled. The Validate Plugin Marketplace Archive endpoint, `POST /v1/organizations/plugin_marketplaces/validate_archive`, answers with a JSON report whose `type` is `"plugin_marketplace_validation_report"`.

**The verdict.** The `valid` field gives the result. It is true when `marketplace.json`, the file that declares the marketplace's plugins, is well-formed and no plugin would be skipped. HTTP 200 shows only that a report came back, and that report may contain `"valid": false`.

**Problems with the whole marketplace.** `manifest_error` is set when nothing could be validated, and `manifest_error_code` is its stable identifier. One example value is `marketplace_sync_manifest_not_found`. Both fields are null otherwise.

**Plugins that would be skipped.** `plugin_errors` holds one entry per plugin that a synchronization would skip entirely. A sample entry has three fields, `error`, `error_code` and `name`, and `marketplace_sync_plugin_missing_manifest` is an example `error_code`.

**Plugins with warnings.** Entries of `plugin_warnings` nest one level deeper. Each has the plugin's `name` and a `warnings` array, whose items in the sample report carry `error_code` and `message`. An example warning code is `marketplace_sync_zipball_symlink_dangling`. Warnings never make `valid` false.

**Descriptive fields.** Three top-level fields remain. `total_plugin_count` is the number of plugins that `marketplace.json` declares, or 0 when it could not be read. `ref` is null for an uploaded archive. `commit_sha` is the unverified commit recorded in the archive's comment, or null when there is none.